The Runway (runway.team) connector for Claude, which gives AI agents access to a Runway instance for mobile app release work, includes a set of release tools. They are named `create_release`, `delete_release`, `create_approval` and `developer_reject_submission`. Two of the names refer to releases directly, one refers to an approval, and one refers to a developer rejecting a submission.